**Q: I just joined a company that uses Claude on a Team plan. Are my old chats saved anywhere, or do they vanish when I close the tab?**

They are saved. On Claude Team and Enterprise plans, the prompts that you send and the conversations that you have are maintained in the product, and the purpose is to let you see your conversation history there. An exchange from an earlier session therefore remains available for you to look back at.

If you no longer want a chat to appear, you can delete it, which takes it out of your visible history. That visible history is not the only place data is held: Anthropic also retains data in its backend systems. This answer covers the commercial Team and Enterprise plans, and consumer plans such as Claude Free, Pro and Max have separate guidance.